Before writing any client code for a recipe app's meal-suggestion service, an engineer wants to see what the service's identity token actually says. Otherwise a first failed call to the Claude API could be either a code bug or a configuration error.

For Workload Identity Federation with SPIFFE, the check is to fetch a JWT-SVID (the workload's signed identity token) straight from SPIRE Agent and decode its payload, before integrating the Anthropic SDK:

```bash
spire-agent api fetch jwt \
  -audience https://api.anthropic.com \
  -socketPath /run/spire/sockets/agent.sock \
  -output json \
 | jq -r '.[0].svids[0].svid' \
 | jq -rR 'split(".")[1] | gsub("-";"+") | gsub("_";"/") | @base64d | fromjson'
```

The first `jq` extracts the token and the second prints its claims, which she compares with what her federation rule expects. On a SPIFFE implementation other than SPIRE, she would obtain the JWT-SVID with that product's CLI or Workload API client and decode the payload the same way.